To see the images or documents that come with a submitted prompt, a TypeScript Agent SDK hook reads `attachments` on `UserPromptSubmitHookInput`, the input of the `UserPromptSubmit` event. Only `type` is guaranteed on each item; `media_type` and `file_path` are optional. The prompt text sits in `prompt`, and `session_title` may be set too. Attachments need Claude Code v2.1.348 or later, which means an SDK release with the same patch number or later, because the SDK version tracks the Claude Code version it bundles.

```typescript
function showPrompt(input: HookInput) {
  if (input.hook_event_name !== "UserPromptSubmit") return;
  console.log(input.prompt);
  for (const item of input.attachments ?? []) {
    console.log(item.type, item.media_type, item.file_path);
  }
}
```